Agent Skills carry a stable status but are not eligible for zero data retention (ZDR). The two properties are separate, and being stable does not make the feature ZDR-eligible. Skill data is retained under the standard policy. A Skill, in this feature, is a modular package of instructions, metadata and optional resources, such as scripts and templates, that Claude uses automatically when relevant.